**Legal research memos in Claude Cowork: an overview**

Claude Cowork can answer a legal research question with a structured memo that carries citations, as opposed to a list of links. Claude Academy presents this workflow as its "Legal research" use case and lists it at about 10 minutes.

The suggested starting point is the Litigation Legal plugin, one of twelve practice-area plugins for legal teams. It has two kinds of job. On the management side, it handles the litigation portfolio: matters, deadlines, holds, demands and outside counsel. On the production side, it does claim charts (both patent and civil), chronologies, depo prep, privilege logs and brief drafting. It adapts to how the user practices litigation, whether in-house, at a firm or solo.

The plugin includes skills that are called by slash names. One example is `/chronology`, which builds or updates a chronology from declared document sources and uploads. It extracts dated events, removes duplicates and tags each event by significance according to the matter theory.

For memo work, the drafting skills, such as `/brief-section-drafter`, matter because of how they treat citations. They tag every citation with the research source it came from, and they mark anything drawn from model knowledge alone as `[verify]`. Those marks tell the lawyer what to confirm before anyone relies on the memo.

The plugin is optional. Where an admin manages plugins and Litigation Legal is not yet available, the user skips that step, because the research memo prompt works without it.